To add a new control, evidence, a risk or a vendor in the Drata platform from Claude, the Drata plugin offers one create tool per record type, four in total. A control is created with `Drata_createControl`, evidence with `Drata_createEvidence`, a risk with `Drata_createRisk`, and a vendor with `Drata_createVendor`. All four appear in the plugin's tool list on the Claude marketplace.